**Checking a channel's connections before you start**

You can ask scratch questions, get digests of other channels, schedule a weekly status digest and hand a thread to a teammate with Claude Tag in Slack even when the channel has no connections. Work that involves GitHub or the issue tracker may need one, and adding it is something an admin does. To find out what Claude can currently reach from a given channel, post `@Claude what can you access from this channel?` there.